**Sample apps listed in build-zoom-team-chat-app**

The build-zoom-team-chat-app skill, part of the partner-built Zoom plugin in Anthropic's knowledge-work-plugins repository, lists four Zoom sample apps in addition to the Chatbot Quickstart tutorial. Claude Chatbot (zoom/zoom-chatbot-claude-sample) is an AI chatbot built with Anthropic Claude. Unsplash Chatbot (zoom/unsplash-chatbot) does image search with a database. ERP Chatbot (zoom/zoom-erp-chatbot-sample) covers Oracle ERP with scheduled alerts. Task Manager (zoom/task-manager-sample) is a full CRUD (create, read, update, delete) app. The skill's file references/samples.md analyzes 10 official samples.